A genealogy assistant built on the Claude API helps people trace family lines over dozens of turns. Users wander off into unrelated questions, and the developer wants to strip Claude's reasoning from those detours while keeping the reasoning on either side.

That pattern breaks on a model with preserved thinking, such as Claude Opus 5.6. Every thinking block carries a record of the block that came before it. Removing one from the middle leaves a gap, and all thinking after the gap becomes invalid.

Three ways of leaving thinking out are allowed: omit the oldest blocks, omit the newest blocks, or omit every block. Picking out blocks in between is not one of them. Whichever option the developer takes, Claude no longer has the reasoning that was omitted, so the genealogy app gives up that earlier analysis of the family records.